`stored_cursor` is the starting point of a backfill against the Claude Compliance API Activity Feed, meaning a walk through older activities:

```text
cursor = stored_cursor
loop:
  if cursor is not null:
    page = GET /v1/compliance/activities?after_id={cursor}&limit=100
  else:
    page = GET /v1/compliance/activities?limit=100
  store(page.data)
  if page.last_id is not null:
    cursor = page.last_id
  if not page.has_more: break
persist(cursor)
```

With no cursor, the request omits `after_id`. Each page's `data` is stored, the cursor advances only to a non-null `last_id`, and a false `has_more` ends the loop. `persist(cursor)` runs once, after every page is stored.